A dropdown in a résumé-feedback web app lets users pick between "June" and "October" versions of the assistant, mapped to `claude-3-5-sonnet-20240620` and `claude-3-5-sonnet-20241022`. A new hire finds that neither option returns feedback and wonders which of the two is worth repairing.

Neither ID can be used any longer. Both are Claude Sonnet 3.5 models, and Anthropic handled them together: it deprecated them on August 13, 2025 and retired them on October 28, 2025, dates that apply to Anthropic-operated platforms such as the Claude API. Requests to a retired model fail, and the Messages API reports a 404 `not_found_error`.

The two share one recommended replacement, `claude-sonnet-5-5`. The new hire can therefore drop the June/October choice, send all requests to `claude-sonnet-5-5`, and test it on sample résumés.